A product manager asks for a summary of a coding session by sending a command through her team's chat thread. Instead of the summary she gets a brief refusal, although the thread is her own.

This is intended. Claude Code 2.1.284 changed `/recap` to decline with a short notice depending on how the command arrives. It declines when relayed from a chat thread, the user's own thread included, and when it comes from a routine or a webhook.

In other places `/recap` runs as before: typed in the terminal, in the Claude apps, in Remote Control, with `-p`, or in an SDK host. To get her recap, she types `/recap` in one of those places, for example the terminal or a Claude app, rather than sending it through the chat thread.